After reading a findings report, a client's engineering director writes back: "Could you send the full chat history behind this, or give my team a login so we can ask follow-up questions ourselves?" The account manager wants to oblige, but her firm delivers this work as a Managed Service approved through Anthropic's Cyber Verification Program.

She has to decline both requests. The Anthropic Cyber Defender Program Requirements (version 1.0, effective November 16, 2026) include a "Deliverables Only" control for Managed Services, which the provider must maintain at all times. Approved End Customers, such as this client, receive finished artifacts: reports, findings and PRs. They get no direct model access, no transcripts and no raw model output. Pasting the model's unedited reply into an email is ruled out as well. Her team can answer the follow-up questions in a finished artifact, such as an updated report or a PR.